A developer who wants a large tool parameter, such as a document or a block of code, to begin arriving sooner doesn't have to pick a particular Claude model to get that behavior. Every model supports it. The feature responsible is called fine-grained tool streaming, and it skips the step in which the Claude API buffers and validates each parameter value before streaming it back.